**Q: Breaking on idle is enough for Managed Agents streams, right?**

No. Idle events don't cover an unrecoverable session error, so a loop that watches only for them can leave its stream open. In Claude Managed Agents (beta header `managed-agents-2026-04-01`), break on the terminated status events as well. The name depends on which stream you are reading: `session.status_terminated` on the session-level stream, and `session.thread_status_terminated` on a thread stream, which is the per-subagent stream in a multiagent session. In Python:

```python
# session-level stream
for ev in stream:
    if ev.type in ("session.status_idle", "session.status_terminated"):
        break

# a child's thread stream
for ev in thread_stream:
    if ev.type in ("session.thread_status_idle",
                   "session.thread_status_terminated"):
        break
```

Give both kinds of loop their terminated check when you watch a coordinator and its children together.